Zoom Realtime Media Streams (RTMS) treats webinar panelists and webinar attendees differently. A webinar note in the RTMS quickstart of the Zoom plugin for Claude, a partner-built plugin in Anthropic's knowledge-work-plugins repository, states: "Panelists have full audio/video streams. Attendee streams may not be available individually." Full streams are therefore described only for the panelist role, while separate streams for attendees are uncertain.